The value `2026-10-21` shows up as a header in the Claude API reference's sample call for deleting an RBAC Group, written in curl as follows:

```bash
-H 'anthropic-version: 2026-10-21'
```

The Delete RBAC Group endpoint (`DELETE /v1/organizations/rbac_groups/{rbac_group_id}`, beta, for Claude Enterprise organizations only) does not require that line. The header it sets, `anthropic-version`, takes a string and is marked optional for this endpoint.